**Push versus pull for Claude Enterprise transcripts**

*We run a scheduled job against the Compliance API. A colleague says Inference hooks can't replace that kind of polling since they exist for security verdicts. True?*

Your colleague's view is too narrow. An Inference hooks server that always allows and archives what it receives is a push-based alternative to polling the Compliance API. With polling, your job goes and asks for data. With Inference hooks, Anthropic sends a signed HTTPS `POST` containing the conversation transcript to your endpoint for each governed request. Your server replies `{"action": "allow"}` unconditionally, then saves the frame, capturing transcripts in real time. The endpoint must be a publicly routable `https://` URL on port 443, and the feature is limited to Claude Enterprise organizations.